**Optional headers when requesting an enrollment URL**

When requesting a Verification Portal link for a user profile's end customer on Claude Platform on AWS, a caller can add a version, beta values and a workspace ID as headers. The version goes in the string header `anthropic-version`, the workspace ID goes in the string header `anthropic-workspace-id`, and `anthropic-beta` holds an array of `AnthropicBeta` values. All three are marked optional on Create Enrollment URL, the beta endpoint `POST /v1/user_profiles/{user_profile_id}/enrollment_url`. Claude API users create an action URL in place of this link.